**What could go wrong on a new model, and the step that covers it**

Several surprises can follow a model switch on Claude Managed Agents (beta), and each has a matching task to finish first. A workspace lacking model access, rate limits or required data retention is caught by the access check. Prompts written for the old model get a review against the new model's prompting guide. Refused turns need refusal handling, and text shown between tool calls needs a progress update check. Differences on real tasks show up in a test on a copy of the agent. Those five tasks make up the pre-update preparation.